**Adaptive thinking plus a task budget: do they interact?**

Yes. Adaptive thinking lets Claude determine when and how much to think, and a task budget counts thinking tokens along with tool calls, tool results and output. Because thinking draws down the same allowance, adaptive thinking scales down as the budget depletes. On Claude Opus 5.6, expect less thinking late in an agentic loop as the remaining tokens shrink.

Account for this when sizing the budget. `usage.output_tokens` already includes thinking, so summing it across a loop's requests captures that share. Task budgets are a Messages API beta, set in `output_config.task_budget` and enabled with the `task-budgets-2026-03-13` header on supported models.